Priya builds an internal agent in TypeScript that compiles reports, and she wants to decide in code which folders its shell commands may read and which they may change. Until now she has asked for this in the prompt.

The TypeScript Agent SDK (`@anthropic-ai/claude-agent-sdk`) has a setting for this. The `sandbox` option of `query()` takes a `SandboxSettings` object, and its `filesystem` property has the type `SandboxFilesystemConfig`, which holds read and write restrictions for sandbox mode:

```typescript
type SandboxFilesystemConfig = {
  allowWrite?: string[];
  denyWrite?: string[];
  denyRead?: string[];
  allowRead?: string[];
};
```

All four properties are optional lists of file path patterns, and each defaults to `[]`. Priya also sets `enabled: true` in `sandbox`, because sandbox mode is off by default. The sandbox depends on platform support, and on Linux it needs tools like `bubblewrap` and `socat`.